A Slack channel's own ID can't stand in for the ID of the record that links a Claude Tag Bundle to that channel. The link has a separate, opaque ID, which stays constant for that pairing even if the Bundle is detached and attached again. Links to Slack workspaces work the same way. The Claude Tag API (beta, Claude Enterprise organizations only) calls this record a Bundle target, `beta_claude_tag_bundle_target`, on `beta/organization/claude_tag/bundles/targets`.